Elena builds an internal MCP server for her company's support tooling. Colleagues whose Claude Code runs on Google Cloud's Agent Platform report that parts of it don't work, though it behaves on her own machine.

On a third-party provider, Claude Code generally skips fetching the feature flags that Anthropic uses to enable some features. With fetching off, several MCP capabilities are unavailable:

- MCP events
- The `claude mcp add --web` command
- File transfers that send files to a connector in a local session
- MCP tasks outside an interactive terminal session, or from a subagent
- Skills from MCP servers

The last item has an exception. Skills from MCP servers work with Claude Code v2.1.347 or later on a cloud provider where an administrator turned them on, so Elena can ask her administrator for that.